**I'm scripting tunnel management in Python. How do I create, look up, list and archive tunnels?**

Work through `client.beta.tunnels`, the beta tunnels resource in the Anthropic Python SDK. A new tunnel comes from `create(**params)`, which maps to POST /v1/tunnels. One existing tunnel comes from `retrieve(tunnel_id)`, which maps to GET /v1/tunnels/{tunnel_id}. Archiving is `archive(tunnel_id)`, sent as POST /v1/tunnels/{tunnel_id}/archive. Each of those three returns a `BetaTunnel`. Listing differs in its return type: `list(**params)` maps to GET /v1/tunnels and gives you a `SyncPageCursor[BetaTunnel]`.

```python
tunnel = client.beta.tunnels.create(**params)
tunnels = client.beta.tunnels.list()
archived = client.beta.tunnels.archive(tunnel_id)
```